"Scaling Managed Agents: decoupling the brain from the hands" is an Anthropic engineering post about the architecture of Claude Managed Agents (CMA). As summarized in the launch-your-agent skill's example bank, it frames the system in three parts. The brain is the model plus the harness, the hands are the sandbox, and the session is the persistent event log. The example bank calls this useful framing language for explaining CMA to a founder "in one breath".